`ca.pem` is the filename under which you save your own certificate authority's certificate for self-hosted Claude Managed Agents. It's needed when that authority signed the certificate of a Model Context Protocol (MCP) host that agents should use. Give `ca.pem` to your server first. After that, allow the host in the settings file and apply that change.